REVIEW.md in anthropics/terraform-provider-anthropic says what a reviewer requests when CI's `breaking-changes` job missed a break. The reviewer asks for the check to be added to `tools/tfcompat`, the tool behind that job, together with a row in its mutation table, `tfcompattest/toy_test.go`, showing that the class of break is now caught. The addition can come in the same pull request or in a follow-up.